`/rest/api/content/{id}/label` is the v1 Confluence Cloud endpoint for changing labels on content. A `POST` adds labels from a JSON array of objects with `prefix` and `name`, and a `DELETE` removes a label identified by the `name` param. The reference in the confluence-api skill of Anthropic's claude-tag-plugins repository uses v1 here because labels have no v2 write endpoint yet.

```
POST /rest/api/content/{id}/label
[{"prefix":"global","name":"howto"}]

DELETE /rest/api/content/{id}/label?name=howto
```